A wholesale bakery emails the maker of its order-taking assistant: "We doubled what we allow your app to spend, and it still refuses." The developer's logs show 429 `enforced_spend_limit_reached` on the bakery's requests.

The bakery changed the wrong limit, and no setting on its side would help. In linked billing, a Claude Platform beta where a customer's Claude organization pays for requests your app sends, the customer does have a spend cap for your app. This 429 is about something else: the developer's own organization reached the monthly spend cap of its usage tier.

Two things clear it. The developer can request a higher monthly spend cap for their organization, or wait until the next month begins (UTC). Resending doesn't help, even as a request the developer pays for. A customer-side cap would instead appear as 402 `linked_organization_spend_limit_reached`.